**Checking the effort level from a hook**

A Claude Code hook (an automatic handler for a lifecycle event) has two ways to see the effort level setting at the time it runs, whether that level is a skill's, a subagent's or the `ultrathink` one. One is `$CLAUDE_EFFORT`. The other is the `level` key of the `effort` object in the JSON input. Both give the same value out of `"low"`, `"medium"`, `"high"`, `"xhigh"` and `"max"`. On models with effort, the `effort` object comes with events that have a tool-use context, among them `PreToolUse`, `PostToolUse`, `Stop` and `SubagentStop`.

```json
{
  "hook_event_name": "PreToolUse",
  "effort": { "level": "xhigh" }
}
```